Claude Sonnet 4.6 defaults to `high` effort, so set `output_config.effort` explicitly in the Messages API to avoid unexpected latency. Effort determines how many tokens a response spends. `medium` is recommended as the best balance of speed, cost and performance for most applications, including agentic coding, tool-heavy workflows and code generation. `low` fits high-volume or latency-sensitive chat and non-coding work, `high` fits complex reasoning, and `max` offers the highest capability with no token constraints.

```python
output_config={"effort": "medium"}
```